**Making a preference stick across a Slack channel**

A casual remark such as wishing that replies were shorter usually won't be retained by Claude Tag, Claude in Slack, since preferences that come up in passing are generally not kept. For a preference to govern all threads in the channel, including teammates' threads, Claude needs a direct instruction to save it as a rule. A message like `@Claude remember for this channel: keep replies short, and always include a link to the source.` does that, with "remember for this channel" serving as the request to save.